Why does the newsletter-drafting tool sometimes quit with a half-finished issue? Its PHP loop stops listening the moment the agent's session goes idle, on the assumption that idle means done.

In Claude Managed Agents, a `session.status_idle` event carries a stop reason. When its type is `requires_action`, the session is waiting on your code, for example to decide on a paused tool call. The loop should keep streaming in that case and answer each paused call at that call's own event. Break on idle only for other stop reasons, then close the stream. With the PHP SDK, where `$stream` comes from `$client->beta->sessions->events->streamStream()`:

```php
foreach ($stream as $event) {
    // handle events; answer each paused call at its own event
    if ($event->type === 'session.status_idle' && $event->stopReason->type !== 'requires_action') {
        break;
    }
}
$stream->close();
```